Areas of a plant floor are not always regular in shape, so the floor layout in Anthropic's claude-for-manufacturing plugin allows two ways to describe one. The basic form is a name and a box, `Name (x,y,w,h)`, for example `Cell A (0.03,0.06,0.44,0.40)`. For an irregular area, outline points can optionally follow the box: `Name (x,y,w,h) [x1,y1 x2,y2 ...]`. All areas go on one line with `;` between them, and `floor-layout.md` calls that header line `Zones`.